Two signed checkpoints with equal tree size but different root hashes are a verification failure for Anthropic's Access Transparency transparency log (beta). So is a log that shrank or cannot prove it extends your saved checkpoint. A served checkpoint is also rejected when its origin is wrong, any built-in key lacks a valid signature, or the signed note is malformed (a root hash other than 32 bytes, say). Checkpoint files are checked too: `--from` needs a signature verifying under the release's built-in ECDSA key, and both `--from` and `--from-trusted` need your origin. Each case ends `axt-verify` with exit status `1`.